Getting a user's marketing data into Claude together with its semantics and business context, through a single integration, is the stated purpose of one Claude marketplace plugin. The plugin is called Funnel, and its listing on claude.com characterizes it as "one trusted integration". According to that listing, the user asks Claude questions and gets the answers "right where you do your work."